**Q: I keep seeing something called Base44 in the Claude plugin marketplace. What is it for?**

The Base44 plugin, listed in the Claude plugin marketplace on claude.com, is for building and deploying Base44 full-stack apps. Its listing describes it in one line: "Build and deploy Base44 full-stack apps with CLI project management and JavaScript/TypeScript SDK development skills". That description names two areas. One is project management through the base44 CLI, the command-line tool for base44 projects. The other is development with the base44 SDK, the library for communicating with base44 services, in JavaScript or TypeScript. The plugin delivers this as a set of skills, which also cover remote development in the Base44 sandbox and troubleshooting of production issues.